A static web host is all it takes to publish the public keys that verify agent identity tokens from self-hosted Claude Managed Agents. The server's own address is the wrong place, as the server offers no keys at the paths that MCP servers and gateways fetch. Pick a hostname you will be able to keep, prefix it with `https://`, and add neither a path nor a trailing slash. The result, for example `https://agents.example.com`, is the issuer URL.